**Comparison: passing along an issue by hand and with Jam's MCP**

Jam, a Claude Marketplace listing for recording the screen and gathering automatic context for issues, contrasts two ways of getting information about an issue into developer tools. One is manual. The other uses Jam's MCP, the link that connects Jam recordings to those tools.

**The manual way.** Jam's listing names three habits that it says its MCP does away with:

- typing reproduction steps by hand, meaning the actions needed to make the issue happen again
- copying and pasting stack traces
- sharing a screen, which the listing calls "screen-share drama"

**The Jam way.** A single Jam link takes the place of those habits. The user drops it into VS Code, Cursor, Windsurf or Claude, and the full recording comes through pre-packaged: video, console, network and logs. Jam's listing states the outcome as "Your tools get instant context, you stay in flow."

**The tools on the Jam side.** Jam's MCP provides six tools. Two carry names that refer to console and network data, `getConsoleLogs` and `getNetworkRequests`. Two have names that refer to visual material, `getScreenshot` and `analyzeVideo`. The remaining pair are `getDetails` and `getUserEvents`.

The claim that this approach removes the manual chores and keeps a developer in flow is made by Jam's Claude Marketplace listing.